**Matchers in Claude Code hooks**

A matcher is the field in a Claude Code hook that filters which tools can trigger it. For tool filtering, matchers apply only to PreToolUse, PostToolUse and PermissionRequest hooks. `"Write"` matches only the Write tool, the pipe syntax `"Write|Edit"` matches either tool, and `"*"` or an empty string matches all tools. Matching is case sensitive, so `"bash"` does not match the Bash tool.

```json
{
  "hooks": {
    "PreToolUse": [
      {
        "matcher": "Write",
        "hooks": [
          {
            "type": "command",
            "command": "your-command-here"
          }
        ]
      }
    ]
  }
}
```